Amara wrote a guard that stops Claude Code from pushing to a release branch. She put a carefully worded reason in the JSON her script prints, then exits 2. The push is stopped, but the message Claude gets is a terse line from stderr, and she worries the guard is half broken.

The guard is holding. When a Claude Code hook exits with code 2 and its JSON output fails schema validation, the hook blocks anyway. Claude Code falls back to the hook's stderr as the blocking reason and writes the validation failure to the debug log.

Amara should look in the debug log for the validation failure and correct her JSON. Once it validates and makes a blocking decision, that decision's reason replaces stderr. Keeping a clear sentence on stderr means the block still explains itself if the JSON breaks again.